After two hundred sensor checks, a greenhouse-monitoring agent on Claude Fable 5.2 has two hundred one-turn notes in its transcript, and the developer fears paying for all of them on every request.

The notes are Claude API `role: "system"` messages with `clear_at: "next_user_message"` (beta `mid-conversation-system-clear-at-2026-08-21`, on platforms that support mid-conversation system messages). Each renders for one turn, then stays in the transcript cleared. A cleared message costs no input tokens yet remains part of the prefix that prompt caching matches, so it is left in place.

Such a message is not cache-eligible: putting `cache_control` on it returns a 400. The breakpoint, the marker that ends a cached prefix, goes on the preceding user turn:

```json
{"role": "user", "content": [
  {"type": "text", "text": "Check bay 4.", "cache_control": {"type": "ephemeral"}}
]},
{"role": "system", "content": "Report humidity first.", "clear_at": "next_user_message"}
```